Devon, a data analyst writing his first agent, has run the function that Claude requested and now holds its return value. His plan is to paste it into an ordinary chat message that begins "Here is what the function said."

The Claude Messages API has a dedicated block for this, the `tool_result` block. It has three fields in the Claude Cookbook's Python loop: `type`, `tool_use_id` and `content`. The `tool_use_id` is the `id` of the matching tool use block, the block in which Claude made the request. The loop converts the function's return value to a string with `str(result)`:

```python
tool_use_id = block.id
result = tool_functions[block.name](**block.input)
content = str(result)
tool_result = {
    "type": "tool_result",
    "tool_use_id": tool_use_id,
    "content": content,
}
```

In this code `block` is the tool use block and `tool_functions` maps tool names to Python functions. The finished block is sent in a message with the role `user`.